One identifier links a Safety Case's file, your response file and the Safety Cases API in Enterprise Frontier Safeguards (beta): the `id` beginning with `rvc_`, which gives the Amazon S3 path `review-cases/<id>.json`. The sending workspace is in `workspace_id` (prefix `wrkspc_`, `null` if none is named). The UTC times of sending and of last update are `created_at` and `updated_at`. Keys of any additional files from Anthropic go in `derived_data_object_keys`, possibly an empty list. The format version, such as 1, is `schema_version`, and newer versions may bring more fields. The remaining fields are `status`, `policy_categories`, `enforcement_action` and `transcripts`.